A dashboard for multiagent sessions in Claude Managed Agents (beta) may show several details per subagent thread: an `agent` snapshot, the thread's `status`, its `parent_thread_id`, and its `stats` and `usage`. One retrieval supplies all five fields:

```
GET /v1/sessions/{session_id}/threads/{thread_id}
```

This request is the GetThread operation.